**Briefing: the cost figures in Anthropic's Code Modernization Playbook**

Anthropic's Code Modernization Playbook supports its account of stalled digital transformation with numbers from two outside sources. Each figure belongs to the firm that produced it.

**McKinsey, on developer time**
- 17.3 hours: the weekly amount the average developer gives to technical debt, bad code and maintenance work like debugging and refactoring instead of building.

**Protiviti, on technical debt**
- Nearly 70% of surveyed organizations called technical debt a primary inhibitor of their ability to innovate.
- 82% of biotechnology organizations said technical debt blocks new feature development.
- 78% of financial services organizations said the same.

The playbook describes the two industry numbers as much more stark than the overall result. The wording also differs: the overall figure concerns the ability to innovate, while the industry figures concern developing new features.

**How the playbook reads the maintenance hours**

The interpretation of the McKinsey figure is the playbook's own. It argues that the maintenance burden feeds a vicious cycle in which teams spend their effort fighting fires rather than shipping new features, so innovation becomes nearly impossible. Talented engineers lose motivation on outdated systems that offer little professional growth or creative problem-solving, and burnout accelerates. The effect reaches whole teams, which settle into a culture of resignation and meet systemic inefficiencies with the default answer "that's just how things work here."